Priya runs a small design studio with six people and a dozen client jobs in motion. She already plans her week by talking things through with Claude, but her projects, her task lists and her sense of who is overloaded all live in a separate tool, Astravue. She wants a way to bring that side of her work into the same place.

The Claude marketplace has a listing for this: the Astravue App, found at claude.com/marketplace/plugins/astravue. Its description reads "Manage projects, tasks, and team workload in one place," which matches what Priya is after. The listing carries an "Add to Claude" button, which opens in a new tab, and that is how she adds the Astravue App to Claude.